**Q: A colleague told me CData Connect AI is free to start with and quick to set up. True?**

Your colleague's account matches the product's listing in the Claude marketplace. The CData Connect AI description there ends with this line: "Set up any source in minutes and get started free." The sources it refers to are the 350+ enterprise data sources, such as Salesforce, Snowflake and NetSuite, that the platform connects to Claude through one fully hosted remote MCP (Model Context Protocol) server. Both points are the listing's claims. The setup time is given only as "minutes", and the free offer is worded as getting started, with no prices or limits stated alongside it.